How does claude-opus-5-6 know how many tokens are left while it works through a long agentic loop with a task budget set? Each stretch of thinking, each tool call, each piece of output and each tool result it processes changes a remaining-token figure that the server inserts into the conversation. In the Claude API's beta task budgets feature, this server-side signal is the budget-countdown marker.